**Q: What's the install command for cma-sandboxes? And can I preview the manifests first?**

The cma-sandboxes chart from anthropics/anthropic-cli is published in an OCI registry, and you pass its `oci://` address straight to Helm. To preview, render it with `helm template`:

```sh
helm template cma oci://us-docker.pkg.dev/anthropic-public-registry/sandboxes/charts/cma-sandboxes --version <version> --namespace cma -f my-values.yaml
```

To install, use the same arguments with `helm install`:

```sh
helm install cma oci://us-docker.pkg.dev/anthropic-public-registry/sandboxes/charts/cma-sandboxes --version <version> --namespace cma -f my-values.yaml
```

Here the first `cma` is the release name, `--namespace cma` is the target namespace, `<version>` is the chart version you want, and `my-values.yaml` is your own values file. The namespace, the Agent Sandbox controller, the gVisor nodes and the chart's other prerequisites must exist before you install, because the chart does not create them.